**Decision guide: choosing a skill in the Vaadin Skills plugin**

The Vaadin Skills plugin in the Claude marketplace lists five skills: `aura-theme`, `vaadin-browserless-testing`, `vaadin-form-layout`, `vaadin-frontend-design` and `vaadin-usage-review`. The questions below separate three of them by the kind of request that each one is meant for.

**Is the request about the theme itself?** Choose `aura-theme`. This skill produces and adjusts CSS configurations for Vaadin's Aura theme. It fits when someone wants to create a new theme, pick colors, change typography, adjust visual styles or customize a design system.

**Is the request a general wish for better looks?** A phrase like "make it look good" points to `vaadin-frontend-design`. That skill guides the agent in creating Vaadin 25 interfaces that are polished and visually distinctive, going further than default theme styling does.

**Is the request to check existing code?** Choose `vaadin-usage-review`. It examines Vaadin code for custom workarounds, meaning code written for something that an official Vaadin API or component already handles. Expect a report and no code changes, because this skill lists what it finds without editing anything.

**Does the request fall outside these three?** Two skills remain. Form layout belongs to `vaadin-form-layout`, and browserless UI testing belongs to `vaadin-browserless-testing`.

As a quick check, a developer who names specific colors or typography is describing work for `aura-theme`, while one who asks for a review or an audit of Vaadin code is describing work for `vaadin-usage-review`.